Comparing every valuation method's range with the current share price is the job of one mandatory chart in reports drafted with Anthropic's initiating-coverage skill. Horizontal bars, each in its own color, show low-to-high values for discounted cash flow (DCF) analysis, next-twelve-months (NTM) trading comps and precedent transactions. The current stock price is drawn as a vertical line, and the chart also states the overall valuation range across methods. The skill's report template, held in the anthropics/financial-services repository, titles this figure "Valuation Football Field".